Having many things due and not knowing which to hand over first is, according to Anthropic, what leaves people stuck with Claude Cowork. The company says the product is not hard to use, and that the trouble lies in turning the idea that "it can do anything" into action while deadlines are waiting. A person may open Claude Cowork and then do nothing with it. Anthropic offers this diagnosis in its description of the on-demand webinar "Claude Cowork in an Hour: Where do I start?"